After a week of back-and-forth messages with a homeowner about a deck repair, a carpenter had the agreed work scattered through the conversation and dreaded retyping it into a formal bill.

In the Claude marketplace, the "[Retiring] Intuit QuickBooks" plugin includes a skill for this, `email-to-estimate-invoice`. It turns a customer email thread into a ready-to-send QuickBooks estimate or invoice. Its description says to use it for requests such as "create an invoice from my email thread", so the carpenter could ask Claude in exactly those words. The same skill handles requests to draft an estimate.

Sending invoices and estimates still works until the connector retires. It leaves the directory on Dec 22, 2026 and stops working in January 2027.